Halfway through a bug hunt on a warehouse routing tool, a developer realizes that the fault sits in a shared library kept in another GitHub repository. Her agent's sandbox has only the routing code, and she searches for a way to add the library on the spot.

Claude Managed Agents (beta) attaches GitHub repositories for the lifetime of a session. To change which repositories are mounted, you create a new session. On a running session she can list the repository resources and rotate their tokens, but swapping the mounted set means starting another.

In Python, she calls `client.beta.sessions.create()` again with a `resources` array holding two `github_repository` entries, one for the routing tool and one for the library. GitHub repositories are cached, so later sessions that use the same repository start faster. For jobs that may cross repositories, she can list them all at creation.